A customer applying directly to Anthropic for Enterprise Frontier Safeguards (EFS) needs a user profile on Claude Platform, or two if they serve Claude to customers of their own. Where none exists, the platform creates one and gives its access type the value `application`. The name to set is `access_type`, written `--access-type` in the CLI, `AccessType` in the Go and C# SDKs, and `accessType` in the PHP and Java SDKs.